For a smart-speaker trivia skill, the design is simple: one question in, one answer out. Its developer decides that the workspace on Claude Platform on AWS must never hold uploaded documents or bulk jobs, and wants IAM to shut every related route.

Denying `CreateFile` and `CreateBatchInference` blocks creation only. A complete lockdown adds seven more actions for getting, listing, canceling and deleting:

```json
{
  "Version": "2012-10-17",
  "Statement": [
    {
      "Effect": "Deny",
      "Action": [
        "aws-external-anthropic:CreateFile",
        "aws-external-anthropic:GetFile",
        "aws-external-anthropic:ListFiles",
        "aws-external-anthropic:DeleteFile",
        "aws-external-anthropic:CreateBatchInference",
        "aws-external-anthropic:GetBatchInference",
        "aws-external-anthropic:ListBatchInferences",
        "aws-external-anthropic:CancelBatchInference",
        "aws-external-anthropic:DeleteBatchInference"
      ],
      "Resource": "arn:aws:aws-external-anthropic:us-west-2:123456789012:workspace/wrkspc_01AbCdEf23GhIj"
    }
  ]
}
```

The ARN is replaced with the skill's own workspace ARN. `CreateInference` is not in the list, so synchronous calls to `POST /v1/messages` are not denied. They still need an Allow policy such as `AnthropicInferenceAccess`, because a Deny-only policy grants no permissions.